**Code review: choosing a documentation tool by its name**

This Python helper was submitted for an agent that looks things up in the Claude Platform documentation. It receives the full tool names that a Claude Code session exposes and returns the one to search with.

```python
def pick_docs_search(tool_names):
    for name in tool_names:
        if name.endswith("search_docs"):
            return name
    raise RuntimeError("no documentation access")
```

**Comment 1: the match is too loose.** Any MCP server can publish a tool called `search_docs`, so this loop may return a tool that has nothing to do with Claude Platform. Ownership is decided by the server's name, which must contain `claude-platform`. Claude Code puts that name inside the full tool name: the prefix `mcp__` comes first and the server name follows, as in `mcp__claude-platform-docs__search_docs`.

**Comment 2: the exception gives up too early.** The Claude Platform docs MCP server is the recommended route, but it is one of two. When its tools are absent from the session, or when a call to one of them fails, the agent should read the docs URL with a web fetch tool or `curl`. It should attempt that fetch and not assume that it is blocked.

**Comment 3: search is one tool of four.** The server also provides `get_doc`, `get_navigation` and `get_api_endpoint`, so the helper should accept the tool as an argument.

Suggested revision:

```python
def pick_docs_tool(tool_names, tool):
    for name in tool_names:
        if not name.startswith("mcp__"):
            continue
        server, _, short = name[len("mcp__"):].rpartition("__")
        if short == tool and "claude-platform" in server:
            return name
    return None  # caller falls back to web fetch or curl
```

The caller needs the same fallback on a failed call as on `None`.